S&P Global's earnings-preview-single skill prescribes a citation format for raw S&P Capital IQ data, such as revenue, EPS, prices or market cap, in the appendix of its report. The entry states the MCP function used and its key parameters:

```
S&P Capital IQ — [function_name](identifier='[TICKER]', line_item='[item]', period_type='[type]', period='[Q# FY####]')
```

Writing just "S&P Capital IQ" with no detail is forbidden, because the reader must know exactly which data point from which tool call produced the number.